**Sending messages while creating a Bedrock session**

Up to 50 user messages can accompany the request that creates a Claude Managed Agents session on Amazon Bedrock (beta), and they are handled in the order given. No event type other than `user.message` is supported there. Every message carries a `content` array that can hold `text`, `image` and `document` blocks. The parameter is `initial_events`, and sending null for it is the same as leaving it out.

```json
"initial_events": [
  {"type": "user.message", "content": [{"type": "text", "text": "List the open tasks."}]},
  {"type": "user.message", "content": [{"type": "text", "text": "Then rank them by effort."}]}
]
```